**Tracing a flagged message to its agent session, even after a 404**

Your Safety Case on Claude Platform lists a message from a Claude Managed Agents session, and you want to know which session. Try the message read in the beta Safety Cases API first. If it fails with a 404 error, as it does for some of those sessions' messages, open the Transcript file that Anthropic wrote to the workspace's Case bucket and get the session's ID there. If the read succeeds, the ID is in the stored request and response, in the same form as in that file, under `details.content`.